What should a regulatory affairs specialist type when he wants help planning a study of his company's experimental drug? He has installed a healthcare plugin for Claude and is unsure which requests it is meant for.

The clinical-trial-protocol-skill in Anthropic's anthropics/healthcare repository answers this in its description, the short text that says when the skill applies. It should be used when users say "Create a clinical trial protocol", "Generate protocol for [device/drug]", "Help me design a clinical study" or "Research similar trials for [intervention]". The bracketed parts stand for the user's own product. The description adds one more case: developing FDA submission documentation for investigational products.

His work fits that last case, and "Help me design a clinical study" matches the listed wording. The README notes that generated protocols are preliminary and are not medical, legal or regulatory advice.